**Minimal Python loop for Claude with thinking and tools?**

*Just want the control flow. When do I stop?*

Stop when `response.stop_reason` isn't `"tool_use"`. Each pass sends a Claude Messages API request, stores the whole response, checks the stop reason, and otherwise returns tool results in one user message. In this Python SDK example, `get_record` is a tool definition with an `id` input and `RECORDS` is a dictionary of records:

```python
while True:
    response = client.messages.create(
        model="claude-opus-5-6",
        max_tokens=16000,
        thinking={"type": "adaptive", "display": "summarized"},
        tools=[get_record],
        messages=messages,
    )
    messages.append({"role": "assistant", "content": response.content})
    if response.stop_reason != "tool_use":
        break
    results = [
        {
            "type": "tool_result",
            "tool_use_id": block.id,
            "content": RECORDS.get(str(block.input["id"]), "Not found"),
        }
        for block in response.content
        if block.type == "tool_use"
    ]
    messages.append({"role": "user", "content": results})
```

The assistant append comes before the check, so the final answer is also saved in `messages`.